**Need a full plan for code review, zero side effects**

*Anthropic CLI, Managed Agents files in a pull request. I want to paste what would happen, field by field, without touching the live resources.*

Add `--dry-run -v` to `ant apply`, the command that syncs resource files to the Claude API:

```sh
ant apply --dry-run -v agents/summarizer.md environments/cloud.yaml
```

This prints the plan with every field and changes nothing, so no agent or environment is created or updated. Name the files you want planned, here one agent and one environment. The plan also covers whatever `claude-lock.json` (the file of resource IDs) already tracks, so read it for entries you didn't write. Use `ant` 2.18.0 or later for `ant apply`.